# Questions and answers: bringing in lawyers after an internal investigation

These answers describe the internal-investigation skill in the employment-legal plugin of Anthropic's claude-for-legal GitHub repository.

**Why does the skill warn non-lawyers about answering a demand, charge or complaint?**
It says such responses have legal consequences. A position taken in the reply is an admission in later proceedings, a defense may be waived inadvertently, and the underlying investigation can lose its privilege. According to the skill, untrained replies to agencies and demand letters regularly create more exposure than the original allegation did.

**Where can a non-lawyer find an attorney, solicitor or barrister?**
The skill points to the referral service of the professional regulator. In the US that is the state bar. England & Wales has the SRA or the Bar Standards Board. For Scotland, Northern Ireland, Ireland, Canada and Australia it names the Law Society, and for other places the jurisdiction's equivalent.

**What should the non-lawyer ask at that meeting?**
The brief that the skill supplies for an unreviewed response suggests four questions: whether the response rests on the right theory, whether defenses are preserved, whether an outside firm should take over, and what needs redaction or a privilege log.

**What does the skill produce for a handoff to outside counsel?**
It defines an outside counsel briefing for litigation or deeper review. The briefing gives full context, including legal exposure analysis. It also lists open evidentiary threads, the credibility issues still contested, and the documents that would be most significant in litigation.

**How is that briefing labeled?**
It carries the plugin's work-product header, a label set in the plugin's configuration that differs according to the user's role.